Where notifications and requests appear in Claude's Organization settings depends on whether the organization has a Home page. With the new menu on a Team or Enterprise plan, organizations that have Home review them there. Everyone else reaches them from the top of the page by selecting the bell.